**When devices can't reach a git server or an HTTPS file host**

Some devices running Claude Desktop on 3P have no network path to a git server or to an HTTPS file host. Those are the two places where a plugin marketplace (a `marketplace.json` catalog of Claude plugins) can be hosted, so the usually recommended marketplace approach doesn't fit such devices. In this situation the administrator should deploy plugins from a directory instead.